Acting on one specific Claude Managed Agents (beta) session requires its ID, a string beginning with `sesn_`, while enumerating sessions works without any argument. Fetching details, deleting and archiving fall in the first group, and listing is the second. The TypeScript SDK exposes them as `retrieve(id)`, `delete(id)`, `archive(id)` and `list()` on `client.beta.sessions`.

```typescript
// No argument needed
await client.beta.sessions.list();

// Each takes a session ID
await client.beta.sessions.retrieve("sesn_011CZxAbc123Def456");
await client.beta.sessions.delete("sesn_011CZxAbc123Def456");
await client.beta.sessions.archive("sesn_011CZxAbc123Def456");
```